Amara, a data journalist, subscribes to Claude Max and wants to write a small program that tags a few hundred council meeting notes. Before she pays separately for programmatic access, she wonders whether her subscription already includes some.

It does. Claude Max, Ultra and Team plans include monthly credits for the Claude API. To claim them, Amara links a Claude Console organization to her plan, and her tagging program's API calls can then use them.

These monthly API credits have limits. They can't be used in Claude Code or in the Claude apps, and that includes extra usage. They also can't pay for Claude usage in third-party apps that's billed through linked billing. If Amara hoped to stretch her chat or Claude Code time with these credits, that won't work.